Anthropic's pattern for retrying refused batch requests, which sends declined requests from a Claude batch to another model, names three Claude Fable models and three Claude Mythos models as supported. The Fable IDs are `claude-fable-5`, `claude-fable-5-1` and `claude-fable-5-2`. The Mythos IDs are `claude-mythos-5`, `claude-mythos-5-1` and `claude-mythos-5-2`.